An operations director at a mid-sized manufacturer asked whether any established company outside the software industry ran its core management work on an AI model paired with a work platform. Cooke, the family-owned seafood company from Blacks Harbour, New Brunswick, is one. As Anthropic reported on August 20, 2026, Cooke runs three functions on Claude and monday.com together: project delivery, resource management, and contract management. monday.com is the work management platform that rebuilt its product around people and AI agents working side by side, with Claude at the core. At Cooke, Claude produces project plans and status reports and keeps contract data accurate, and the risks and issues it surfaces go into logs kept in monday.com. The director noted those three functions as the scope to compare with her own company's needs.